Reconciliation, the month-end close and the earnings-night model update are common first processes for an investment firm starting with Claude. The advice is to choose just one, and to make it a process the team is already measuring. Its baseline consists of two written figures: the time the work takes today and how often it comes out right. These recommendations come from Anthropic's guide "The AI investment firm."